A facilities developer named Tomás wants Claude to tell staff plainly when the room booking system is down. At the moment Claude only learns that the tool failed, because the library that calls the booking API raises its own exception when no response comes back.

His MCP server uses version 2 of the MCP Python SDK, where `ToolError` is the exception that stops a tool's function and sends a message to Claude. He wraps the call, intercepts the library's exception, and raises `ToolError` in its place:

```python
from mcp.server.mcpserver.exceptions import ToolError

# Inside find_available_rooms:
try:
    rooms = await api.get("/rooms")
except httpx2.RequestError:
    raise ToolError(
        "The booking API isn't responding. "
        "Tell the staff member to try again later."
    )
```

Here `api` is the connection to the booking API, provided by the `httpx2` library. Claude now reads what failed and what to tell the staff member.